`agents.create` does not belong inside a request handler in Claude Managed Agents. Agents are persistent: one call makes the agent, and its ID is stored and reused afterwards. In a production Python application, `client.beta.agents.create` runs in setup code, while each incoming request calls only `client.beta.sessions.create` with the saved ID.

```python
def handle_request(client, agent_id, environment_id):
    # agent_id was saved when setup code called agents.create
    return client.beta.sessions.create(
        agent=agent_id,
        environment_id=environment_id,
        async_tools={"type": "enabled"},
    )
```